Kofi, a logistics planner, has just created a scheduled agent and started it by hand twice to test it. When he checks the timestamp of the latest run, it is still empty, and he suspects a bug.

Nothing is broken. In the `anthropic_beta_deployment` resource of the Anthropic Terraform provider, the read-only attribute `schedule.cron.last_run_at` records the time the most recent scheduled run actually started. Manual runs do not update it, and it stays null until a scheduled run completes. Kofi's two test runs were manual, so the value will remain null until the cron schedule produces a completed run.

The attribute also outlives the deployment's active life: it is preserved after the deployment is archived, so Kofi can still see when the last scheduled run began.